**Can a Claude SDK client have both a key and a token?**

*I remember configuring an API key and an auth token together, and both showed up on the wire. Still true after moving to API version `2026-10-21`?*

That was the older behavior. Python SDK v1, TypeScript SDK v0 and C# SDK v12 sent both when a client had both, each in a separate header: `X-Api-Key` for the key and `Authorization` for the token.

In the SDK versions for Claude API version `2026-10-21`, the key moved to `Authorization: Bearer <key>`, the header that tokens use. Since the two share a header, a client holds one credential. Supplying a key and a token together raises `ValueError` in Python v2, throws a `TypeError` in TypeScript v1, and throws an `ArgumentException` in C# v13.